A new hire on a finance team is asked to tidy the reference records in the firm's crypto books: company details, contacts, assets and any outstanding issues. He wants to see what Claude can touch in those areas. The firm uses Breezing, the crypto accounting software, and the Breezing connector for Claude includes tools in four groups.

Companies:
```
companies_list
company_get
company_update
```
Contacts:
```
contacts_create
contacts_get
contacts_list
contacts_update
```
Assets:
```
assets_list
assets_update
```
Issues:
```
active_issues_list
active_issues_refresh
```

Two conditions from the Breezing listing in the Claude marketplace apply to his cleanup. Every tool that changes data is flagged, so Claude asks him to confirm before it writes. The connector also never deletes records, so removing anything is an action that stays in the Breezing dashboard.